**Q: I already use Claude Code with my claude.ai login on this machine. My agency is moving us to Claude for Government. Should I do anything before signing in the new way?**

Remove the earlier claude.ai sign-in before your first gateway sign-in, which is the sign-in through the **Cloud gateway** screen that your agency's managed settings enable. In a terminal, run:

```bash
claude auth logout
```

In VS Code, the **Claude Code: Logout** command does the same job. Mind the order, because signing out later also removes the gateway sign-in. Since you have used Claude Code on this device before, start the Claude for Government sign-in afterward with `/login` at the Claude Code prompt. Claude Code is in early access in Claude for Government.